**Q: I have a nagging feeling that part of our ad budget buys clicks that never turn into anything. Can Adspirer Search Ads find that, and will it start cutting things by itself?**

The Adspirer Search Ads plugin for Claude has a command built for this:

```
/wasted-spend
```

It looks across Google Ads and Microsoft Advertising for spend that is not converting, in places such as search terms, keywords and campaigns. After finding the problem areas, `/wasted-spend` proposes fixes. It will not cut anything on its own, because the proposed fixes are applied only after you approve them. You can review what it found and decide before any change is made.